**We archived an old support agent in Claude Managed Agents and now want to fix a typo in its description. Possible? And on a live agent, would that edit blank out the other fields?**

The archived agent can't be edited, because the API rejects every update to an archived agent, however small. On an agent that isn't archived, the fix is safe. Updates in Claude Managed Agents (beta) are partial: a request that carries only `description` changes only `description`, and the fields you leave out, such as `system`, `tools` and `skills`, keep their stored values. An agent is a versioned configuration, so when the update changes that configuration, the agent gets a new version.